When a plugin marketplace reached by URL expects particular HTTP headers, a third-party (3P) Claude Desktop deployment can supply them through a helper. The helper prints the headers as a JSON object, matching the output of `headersHelper` for managed MCP servers, and they accompany each request to the marketplace. The helper is the `credentialHelper` of a `url` marketplace in `allowedPluginMarketplaces`. Version v2.9939.2 added this output on 2026-09-24 alongside the older token and credential-line forms.